**Q: My Claude tool definitions are nested JSON. Do I feed that JSON straight into an embedding model to make the tools searchable?**

The Claude Cookbook recipe "Tool search with embeddings" doesn't. Since tool definitions are structured JSON objects with names, descriptions and parameters, its Python code works in two steps.

First, it converts each tool into a human-readable text representation. The recipe's `get_weather` tool becomes:

```
Tool: get_weather
Description: Get the current weather in a given location
Parameters: location (string): The city and state, e.g. San Francisco, CA, unit (string): The unit of temperature
```

Second, it generates an embedding vector (a numeric representation of meaning) from that text with SentenceTransformer's all-MiniLM-L6-v2 model, loaded like this:

```python
from sentence_transformers import SentenceTransformer

embedding_model = SentenceTransformer("sentence-transformers/all-MiniLM-L6-v2")
```

The embedding model therefore receives the readable text and not the raw JSON.